Opening an issue on GitHub is how Anthropic asks users to report that something broke, or that something could work better, while Claude Code reacts to events from Model Context Protocol (MCP) servers. Anthropic says the feature may change as it learns from user feedback. This request and caveat apply to the MCP events beta in Claude Code, announced on December 15, 2026.